**invoice-chase: fallback when a PayPal reminder fails**

According to the invoice-chase skill in Anthropic's small-business plugin, PayPal reminders work only if the customer has an active PayPal account. If PayPal returns a send error, the skill tells Claude to fall back to queuing a mail draft and to report that it did so, in this form: "PayPal send failed for [customer] — queued as [mail app] draft instead." Silently dropping the reminder is not allowed.